The skill-development skill, part of Anthropic's plugin-dev plugin in the anthropics/claude-plugins-official repository, says in Step 5 (Validate and Test) that validating a Claude Code plugin skill differs from validating a generic skill. It lists eight checks: the directory is in `plugin-name/skills/skill-name/`; SKILL.md has frontmatter with name and description; the description includes specific user queries as trigger phrases; the body uses imperative/infinitive form, not second person; SKILL.md is lean (~1,500-2,000 words) with detail in references/; all referenced files exist; examples are complete and correct; and scripts are executable and work correctly.